Positive user feedback on advanced presentation tasks rose 30% when one company tested a new model against its existing solution. Those tasks, such as building a presentation out of a long document, had been the weak point of the company's first large language models, drawing roughly equal shares of positive and negative responses. Anthropic's customer story reports the 30% gain as the result of Gamma's A/B test of Claude 3 Haiku.